A customer support lead keeps hearing from people who are unhappy with what her company's AI feature produces. She wonders whether anyone has made that kind of unhappiness a driver of development work, and she would like a case to show her engineers.

The Code w/ Claude 2026 session "Evals for taste: Hill-climbing a slide-generation agent" offers one. Its description reports that a rubric-driven, replayable eval system, which is an evaluation setup scored against set criteria and able to be rerun, was built from real user projects. The description then says that this system "Evolved into dev flywheel powered by real user dissatisfaction signals." A dev flywheel is a development loop that sustains its own momentum. By the description's account, what powered this one was signals that real users were dissatisfied, the same kind of evidence that the support lead hears about.